**Having new plugin versions scanned**

A Claude Enterprise organization can have plugin versions checked as they are stored by enabling a setting in claude.ai. Coverage is not total: claude.ai exempts some versions, and those saved before the setting was turned on might carry no result. The option is unavailable to organizations on zero data retention or customer-managed encryption keys. This feature is content scanning. The Plugins API returns its outcome in `content_scan`, where `null` means that version was not scanned.